**Create session**, the final button in the Claude Console's session dialog box, saves the new agent and opens the Claude Managed Agents session. Before clicking it for a server behind an MCP tunnel (research preview on Claude Platform), review **Credential vaults** and remove any vault the session does not need. If one remains, select the checkbox confirming that you are authorized to use it. Afterward, ask the agent to use one of the MCP server's tools; you should see a tool call and then its result.